The Nakama coordinator is the agent that acts as operations manager for Shahboz Ibragimov's fleet on Claude Managed Agents. One of its inputs is a morning brief of product and pricing updates that Claude posts. The coordinator picks up that brief and writes the necessary changes into the fleet's shared knowledge base, a memory store that every agent reads and writes. Ibragimov, a business development representative on Anthropic's Japan team, described this in October 2026.